**Q: Scheduled sitreps in claude-tag-oncall shut off on their own once the incident is resolved, correct?**

Correct: scheduled sitreps (situation reports) from the `incident-sitrep` skill stop by themselves at resolution. They differ from requested ones in other ways too. A scheduled sitrep is posted at the incident channel's top level, runs hourly or slower, is shorter, and shrinks to a "no change" one-liner when nothing moved. A sitrep that someone asks for goes in the thread where they asked. Versions aimed at customers, execs or support are produced for a person to review and send.